# How to get PR Steward working on a bot's pull request

Claude Code's PR Steward works on pull requests from another service's bot only on github.com, and only when the repository lists that bot. On GitHub Enterprise Server, or when `claude[bot]` opened the pull request, you fix failing checks yourself.

Follow these steps after the comment `PR Steward didn't start: a bot opened this pull request`:

1. On the default branch, list the bot in the `steward:` block of `.claude/skills/steward/SKILL.md`.
2. Ask an Owner of your Claude organization to check that the repository's **Steward** setting is **On** or **On (including drafts)**.
3. Wait up to an hour if the repository had no `steward:` block until now.
4. Comment `@claude steward` from an account with write access.

A mistake in step 1 can lead to `PR Steward can't read this repository's settings for bots`. Make the fix that the comment describes. Then confirm that each bot follows the form `bot:renovate`, that `bot_authors` holds no more than 20 bots and leaves out `bot:claude`, and that `bot_authors`, `max_usd_per_pr` and `allow_auto_merge` are the only keys used.

Two more comments can appear on bot pull requests:

- `PR Steward didn't start: it doesn't start by itself on a pull request from github-actions[bot]`. Commenting `@claude steward` starts it on that pull request.
- `PR Steward didn't start: it pushes commits to a pull request's branch`. GitHub doesn't give PR Steward enough to tell that the bot created the branch or made the latest push, which can happen after a person pushes there. Comment `@claude steward` only if you want PR Steward pushing to that branch too.